**Q: I've set up IMAP and CalDAV clients for years. Am I right to think of Fastmail's MCP server as one more API next to those?**

Yes, and Fastmail uses that same comparison. Its Claude marketplace listing suggests thinking of the MCP server as another API sitting alongside IMAP, CalDAV and CardDAV. The difference, by Fastmail's account, is the intended user. Those three are designed for mail apps or calendar clients, whereas the MCP server is designed for AI models to use directly. MCP itself is an open standard, tied to no single AI provider, for how AI clients talk to external data and tools.